**Okay, the staged campaign was approved and applied. What should the commerce-agents merchant agent tell me now, and who actually sends it?**

After an apply, the marketing-campaigns skill in anthropics/commerce-agents instructs Claude to say where the send now sits in the host's campaign system. The host is the deployment that runs the merchant agent. That system is the one that carries things out from there: the send date and the spend both belong to it. Claude's part at this stage is to report the send's place in that system, while scheduling, sending and spending happen on the host's side.